**Errors that are not exit conditions**

An event loop written to break on any error stops too soon in a Claude Managed Agents session with async tools. The agent's scripts, which make its tool calls, can remain open after an error is reported, so the client has to keep reading. The Python reference client exits at an idle event whose `stop_reason.type` isn't `requires_action`, or at `session.status_terminated`. It shows `event.error.message` and moves on when the event is `session.error`.